**Specification: a `should_run` gate for custom tool calls (Python)**

Claude Managed Agents (beta, header `managed-agents-2026-04-01`) does not execute custom tools. Your application does, so it needs a gate that it consults for every call, before the tool starts. This specification defines one.

*Input.* The gate reads the call's `evaluated_permission`, the outcome of the tool's permission policy for that call. Java and PHP spell the field `evaluatedPermission`, and C# and Go spell it `EvaluatedPermission`. The application supplies two facts of its own: whether it approved the call, and whether the call has closed.

```python
def should_run(evaluated_permission, approved, closed):
    if closed:
        return False
    if evaluated_permission == "allow":
        return True
    if evaluated_permission == "ask":
        return approved
    return False
```

*Required behavior.*

| `evaluated_permission` | Approved | Closed | Action |
| --- | --- | --- | --- |
| `allow` | not needed | no | Run the tool, send the result |
| `ask` | yes | no | Run the tool, send the result |
| `ask` | no | no | Do not run |
| `deny` | not possible | no | Skip |
| any value | either | yes | Skip |

Only two rows lead to execution. The `deny` row is the mirror image of the `allow` row: nothing runs, and the agent is told through a tool result that the call was denied.

The closed test comes first because it overrides both running rows. A call can close while it waits its turn, for example when the session is interrupted, and an earlier `allow` or approval is then no reason to execute it.

*Constraint.* Do not reuse a verdict by tool name. Each call carries its own value, so the gate runs once per call.